**Q: Just checking: in the initiating-coverage skill, the product revenue total and the geography revenue total have to come out the same, right?**

Yes, and both must also equal total revenue. In Anthropic's financial-services repository, the equity-research plugin's initiating-coverage skill gives Claude three verification checks for the revenue model in Task 2, its financial modeling workflow. The first is written as "Revenue by product total = Revenue by geography total = Total revenue." The second is that all percentages sum to 100%, and the third is that growth rates are calculated correctly. If the product table and the geography table show different totals, the model fails the first check.